# Three rejections of a thinking type, and what each reveals about the model

When a Claude API request tries to switch thinking off with a value that the model does not take, the response is a 400 `invalid_request_error`. Two phrases in this family of errors have fixed meanings. "Thinking is disabled" includes requests that use `"between_tools"`. "Enable thinking" refers to adaptive thinking, which a request gets by omitting `thinking` or by sending `{"type": "adaptive"}`.

The first rejection names the replacement value. Claude Sonnet 5.5 uses `"between_tools"` where Claude Opus 5 and Claude Haiku 5.5 use `"disabled"`, and it answers `"disabled"` with a message that starts this way:

```text
To turn thinking off on this model, send "thinking": {"type": "between_tools"} instead of {"type": "disabled"}.
```

Resend with `{"type": "between_tools"}`, keeping effort at `high` or lower.

The second rejection is the reverse mistake. `"between_tools"` belongs to Claude Sonnet 5.5 alone, so any other model answers:

```text
"thinking.type.between_tools" is not supported for this model.
```

Choose a thinking type that the target model accepts.

The third rejection comes from a model that always thinks:

```text
"thinking.type.disabled" is not supported for this model. Use "thinking.type.adaptive" and to minimize thinking, set "output_config.effort" to "low".
```

Such a model treats `"between_tools"` the same way and puts that name in the message. The remedy is to drop `thinking` and reduce effort, or to pick a model that can turn thinking off.

Claude Sonnet 5.6 always thinks. Its rejection of `"between_tools"` begins like the second message and continues with the advice from the third. Starting at `low` effort limits the cost and latency that thinking can add on that model.